**Q: I've been asked to design Claude training for my company and don't know how to order it. Is there a recommended structure?**

Anthropic offers a three-step curriculum model based on its AI Fluency Index:

1. Teach the signature move first, the gateway behavior that lifts other skills (iterating in Chat, clarifying the goal in Claude Code and Claude Cowork).
2. Advance along the Description spectrum, the range of ways to shape Claude's output, from one response to every response.
3. Revisit Discernment, the evaluation of what Claude returns, at every step.

Each learning experience, whether a formal module or a quick team session, should reinforce the product's signature move, introduce features relevant to the learners and close with a Discernment check. That closing "now question it" step keeps critical evaluation in the loop.